**Keeping a connector choice from being argued twice**

An engineer who inherits a plant integration needs to know why it uses, say, a database view instead of an API wrapper, and a choice with no written reasons tends to be reopened months later. Anthropic's Claude for Manufacturing plugin addresses this by having Claude document the chosen access tier, the reasoning, the rejected alternatives and the evidence against them. The plugin ranks this record above the connector code in importance. The instruction is Step 5, "Pick the tier, and record why," of its `custom-connector` skill.